# Architecture sketch: two inputs for a chat tag table

Suppose a service keeps a table of tags for claude.ai chats in a Claude Enterprise organization that is eligible for tags. A tag is a key and value, such as a cost code, that a user sets on a chat outside any project. Users can tag local and remote sessions too, but this table covers chats.

**Input 1: current values.** The Compliance API's List chats and Get chat messages endpoints both return a `tags` object that maps each key to its present value, for example `{"cost_code": "CC-4410"}`. An untagged chat has `{}`, and the field is never `null`, so the parser needs no null branch.

**Input 2: change signals.** Editing a tag might leave the chat's `updated_at` untouched, so polling on that field can overlook the edit. The `claude_chat_tags_updated` activity in the Activity Feed is the way to follow edits. It names the changed tag keys by ID (prefix `tkey_`) and never includes key text or values. The service rereads `tags` for values. To turn a `tkey_` ID into key text, it gets the tag key by ID, which takes a separate credential: an Enterprise Admin API key with the `read:project_tags` scope.

**A change that input 2 never reports.** While a chat sits in a project, `tags` is `{}`, and the project's tags never show up there. After the chat leaves the project, its own tags return. Neither move records the activity, so a periodic reread through input 1 is what catches them.

**Failure path.** When the API can't read a chat's tags, the request gets a 503 and the service retries with backoff. On List chats, one such chat fails the whole page, so the retry covers the page.